Step 3 of the `tres-request-skill-update` skill, titled "Dig Deeper", is the questioning stage of the feedback flow in the TRES Finance plugin for Claude Code. After the user's feedback has been assigned a category, such as bug report or feature request, the skill tells Claude to ask follow-up questions targeted to that category. Claude is to ask one or two at a time, keep the exchange conversational rather than interrogative, and skip anything the user has already answered. The stated goal is enough detail that someone reading the feedback can understand the context and take action without asking follow-up questions.